Asking Claude about an invoice, a bank transaction, a ledger, a financial statement or VAT requires giving it a view into the accounting records. For companies that keep those records in Pennylane, an accounting and financial management platform, the Pennylane connector supplies that view. Claude can read but not write, and nothing becomes visible to it beyond what the signed-in person can already see in Pennylane.